Before approving any add-on for his agency's designers, Devon, the IT administrator, wants an inventory: what pieces does this accessibility tool bring with it, and where does it run?

The listing for the Accessfy Accessibility Checker – WCAG 2.2 plugin in the Claude marketplace answers under "What's included". The first item, Accessfy, is marked "Runs on your computer", so it would run on each designer's own machine. Next is accessfy-audit, which checks pages and documents with the Accessfy tools. Five slash commands follow: /audit, /doc, /fix, /report and /sr. After them comes accessfy-auditor, which runs a check-and-fix loop on a page and its source code. The last item is PostToolUse, which runs after a tool call. Devon's inventory therefore has nine entries, five of which are commands.